Constructors in v13 of the Claude API C# SDK (API version `2026-10-21`) set required one-value properties themselves. In v12 each of these had an enum with one member, `BetaManagedAgentsTextBlockType.Text` being one. Expect the change mostly on `Type` in `Agents`, `DeploymentRuns`, `Deployments`, `Dreams`, `Environments`, `MemoryStores`, `Sessions`, `UserProfiles`, and `Vaults` under `Anthropic.Models.Beta`.

```csharp
var block = new BetaManagedAgentsTextBlock { Text = "Hello Claude!" }; // Type is filled in
```

Following the pattern `TextBlockParam.Type` used earlier, the property's type is now `JsonElement`.